Compliance Access Key and Console Admin API key, the two key types for the Compliance API, differ in who creates them and where. The primary owner or an organization owner creates a Compliance Access Key, and does so in claude.ai. An organization admin creates a Console Admin API key, and does so in Claude Console. The first gives full Compliance API access. The second gives Activity Feed access, provided the Compliance API is enabled for the organization at the time the admin creates the key.